A minor release of the Anthropic C# SDK is allowed to include a breaking change when that change isn't expected to impact the vast majority of users in practice. This is one of two exceptions to the SemVer conventions that the `Anthropic` NuGet package generally follows. "The vast majority" does not mean everyone, so a small number of applications calling the Claude API from C# could still be affected after upgrading to a new minor version.